A Core Maintainer vote on a Model Context Protocol (MCP) Specification Enhancement Proposal (SEP) has three possible results. When neither side exceeds half of the Core Maintainers, the proposal is held for revision or later review under the status `draft`. When over half oppose it, the author may still revise it using the feedback and submit it again, but its status becomes `rejected`. Only support from over half of the Core Maintainers makes it `accepted`.